An Auto mode action in Claude Desktop on 3P may pause for a user's approval, or not run at all, once February 16, 2027 has passed. That outcome applies to actions that require a safety review but receive none from the provider, such as Microsoft Foundry. Where the provider does supply the review, nothing changes for the session. The cause is the end of Claude Code's built-in safety check, which covers unreviewed actions until that date.